**Claude Tag version** is one of two controls on the page of each Slack workspace and channel in the Claude Tag admin settings, and the other is an enable switch. The version matters for bundles, which only apply where the New version answers. A Team plan organization that has the single **Respond in channels** switch has no **Claude Tag version** controls.